From a shell, a workspace's set-up Slack channels can be fetched with one curl command that needs an API key in `ANTHROPIC_API_KEY` and Slack's workspace identifier in place of the placeholder value:

```bash
curl -G https://api.anthropic.com/v1/organizations/claude_tag/slack_channels \
    -H 'anthropic-version: 2026-10-21' \
    -H 'anthropic-beta: experimental-claude-tag-2026-10-21' \
    -H "Authorization: Bearer $ANTHROPIC_API_KEY" \
    -d 'slack_workspace_id=slack_workspace_id'
```

Because of `-G`, the data given with `-d` ends up in the query string of a GET request. The version header is `2026-10-21` and the beta header is `experimental-claude-tag-2026-10-21`. The operation being called is List Slack Channels, from the Claude API's beta Claude Tag organization API.